Memory that never persists is the symptom of serving a memory-backed Claude Managed Agents session with the `ant` CLI worker in a self-hosted environment. The session itself runs, yet the agent sees an unpopulated `/mnt/memory/<store-name>/` and nothing is synced back, because that worker mounts no memory stores. The host can keep claiming work with `ant beta:worker poll --on-work`, provided each session's sandbox runs the SDK worker through `EnvironmentWorker.handle_item()`.